**Adding Azure Functions next to our AKS cluster: does the Anthropic issuer need a change?**

*The cluster already calls the Claude API through Entra Workload Identity. The Functions will use a managed identity in the same Entra tenant.*

Yes, change one field. Set the federation issuer's `max_jwt_lifetime_seconds`, the longest Entra token lifetime Anthropic accepts, to `86400`. The wizard's `7500` covers the default 60- to 90-minute `client_credentials` tokens on AKS, but managed identity tokens carry up to 24 hours between `iat` and `exp`. When one Microsoft Entra tenant runs both kinds of workload, `86400` covers both paths.

There is a security cost to weigh: the longer the accepted lifetime, the longer a leaked Entra token can still be exchanged for an Anthropic access token.